**Default model on a custom role**

A custom role in Claude Enterprise can carry a default model of its own. The default model is the one that new conversations start on. For members of that role, the role's default overrides the organization default, which is the model chosen for the organization as a whole. A coding team's custom role, for example, can start its members on a different model from the one the rest of the organization begins with.